"Verify data integrity" is Step 2.5 of datapack-builder, the data pack skill in the investment-banking plugin of Anthropic's financial-services repository, and it closes the normalization phase. The step confirms with formulas that subtotals sum correctly, verifies that the balance sheet balances, and checks that cash flow ties to balance sheet changes. It also cross-checks numbers across tabs for consistency. Any discrepancies it finds are flagged for investigation.